# Briefing: what the Zoom plugin's Meeting SDK Android Guide covers and how it was validated

**The document.** The Meeting SDK Android Guide is the file `skills/meeting-sdk/android/android.md` inside the partner-built Zoom plugin for Claude, which lives in the GitHub repository anthropics/knowledge-work-plugins. The plugin helps with planning, building and debugging Zoom integrations.

**Its scope.** The guide deals with integrating the Meeting SDK (software development kit) on Android. It names five areas: default UI, custom UI, authentication, starting and joining meetings, and in-meeting feature modules.

**Its validation snapshot.** Under this heading the guide records three kinds of material that stand behind it.

| Kind of material | What the guide lists |
|---|---|
| Crawled documentation paths | `get-started`, `integrate`, `start-join-mtg-webinar`, `default-ui`, `custom-ui`, `resource/error-codes` |
| API reference snapshot | Class, interface and function maps from `index.html`, `annotated.html`, `classes.html`, `files.html` and the `functions*` pages |
| Local package checked | `zoom-sdk-android-6.7.5.37500` |

**Notes on the snapshot.** The guide says that the crawl "includes" those six documentation paths, so the list states what was covered without claiming to be complete. The same word introduces the API reference maps. For the package, the guide reports three kinds of content: the file `mobilertc.aar`, sample apps, and dynamic sample modules. The version string in the package name, `6.7.5.37500`, identifies the Android SDK build against which the check was made.